A lawsuit has just been filed against a property management company, and its counsel must tell staff to keep everything related to the dispute. Later she will need to renew that notice, check where it stands and eventually lift it. A notice of this kind is a legal hold, and the `litigation-legal` plugin in Anthropic's anthropics/claude-for-legal repository manages holds with one command:

```
/litigation-legal:legal-hold [slug] [--issue/--refresh/--release/--status]
```

The `[slug]` is the matter's short name, and the flag selects the action: `--issue` issues the hold, `--refresh` refreshes it, `--release` releases it and `--status` reports on holds. She would start with `--issue`. The command writes a `.docx` and updates the plugin's log. Like every output of the plugin, the document is a draft for attorney review.